**I expected a separate shadow toggle in Inference hooks and can't find one. Where is it?**

Shadow mode is one of the **Mode** choices under **Failure handling** on the Inference hooks settings page, next to **Allow the request** and **Block the request**. Claude Enterprise members with the Owner or Primary owner role can configure it. Select **Shadow mode**, then turn on **Enforce verdicts**, because prompts flow to your AI security server only once that switch is on. From then on the server returns verdicts and its denies block nothing.

To leave, set **Mode** to **Allow the request** or **Block the request**. Verdicts are enforced again once enforcement is on, so a deny then blocks the request.